Read, map, store: in that order your own pipeline handles Security posture activities from the Anthropic Compliance API when you want them in an open schema for security events. The mapping step is yours to run. Its attributes follow version 1.6.0 of the schema, so a validator on any other version calls for a check of those attributes against it. The schema is the Open Cybersecurity Schema Framework (OCSF).